Where a piece of output gets written is the decision of the substantive skill that produces it in Anthropic's AI Governance plugin (ai-governance-legal, claude-for-legal repository). All that skill receives from the file-management layer is the identity of the active matter folder. The same layer makes no judgment on whether cross-matter reading, the opening of files in other clients' matter folders, is appropriate. It checks the `Cross-matter context:` flag in the practice-level CLAUDE.md and follows the value it finds. That file-management layer is the matter-workspace skill.